**I enabled member exports but have no "Export data" button myself. Bug?**

*I'm our Primary Owner. I switched on "Allow members to export their own data," and my teammates see the personal export button in Claude. I don't. Did I break something?*

Nothing is broken; this is expected. Primary Owners of a Claude organization don't see the personal "Export data" button, even with that setting on. Your role exports the whole organization's data instead. On a Team or Enterprise plan, go to Organization settings > Data and privacy in the Claude web app or Claude Desktop and click "Export Data." A download link is emailed to your account's address once the export is processed.